**Age, performance status and life expectancy criteria (clinical-trial-protocol skill)**

The clinical-trial-protocol skill in Anthropic's anthropics/healthcare repository asks Claude for one age criterion that gives a range and a rationale for its limits, with "Age ≥18 years and ≤75 years" as the example. It asks for one performance status criterion, a rating of the participant's functional ability, naming both a scale and a threshold, such as "ECOG Performance Status 0-1" or "Karnofsky Performance Status ≥70%". If applicable, one more criterion sets a minimum life expectancy, for example "Life expectancy ≥6 months per investigator judgment".